**Q: What does the Zoom Video SDK for Web offer for processors, and how do I check that they are supported?**

Processor methods are part of Stream, the media object that `VideoClient.getMediaStream()` returns after joining. The API reference in the partner-built Zoom plugin separates creating a processor from adding it. `createProcessor(params)` returns `Promise<Processor>`, and you then pass that processor to `addProcessor(processor)` or `removeProcessor(processor)`, both of which return `Promise<"">`. Support is checked per media type with three boolean methods: `isSupportVideoProcessor()`, `isSupportAudioProcessor()` and `isSupportShareProcessor()`.

```typescript
if (stream.isSupportVideoProcessor()) {
  const processor = await stream.createProcessor(params);
  await stream.addProcessor(processor);
  // later
  await stream.removeProcessor(processor);
}
```